The `httpx` package is no longer what the Anthropic Python SDK is built on. Since version 1.0, `anthropic` uses `httpx2` for its Claude API traffic. Objects created from `httpx`, including `httpx.Client`, `httpx.Timeout`, transports and limits, are rejected or fail at request time. Code that imports the HTTP library itself should bring in `httpx2` under the familiar alias:

```python
import httpx2 as httpx
```